A product lead at a studio ships the same language-learning app on phones, tablets, Macs, a headset and a watch. Before approving a new AI feature, he needs to know which Apple operating system versions can run it.

For Claude support in Apple's Foundation Models framework, Anthropic's June 8, 2026 announcement lists five: iOS 27, iPadOS 27, macOS 27, visionOS 27 and watchOS 27. The Foundation Models framework is Apple's way of reaching models natively from Swift, and Anthropic's Swift package works through it to call Claude for more complex workflows. All five of the studio's platforms appear on the list, each at version 27, so that is the version his team should plan the feature around. Anthropic said the support would be available the day after the announcement.